Exploring the organizations, groups and tags of an open data portal based on CKAN is covered by seven tools in one Claude marketplace plugin. For groups there are `ckan_group_list`, `ckan_group_show` and `ckan_group_search`. Organizations get a matching trio, `ckan_organization_list`, `ckan_organization_show` and `ckan_organization_search`, and `ckan_tag_list` is the tool for tags. All seven are part of CKAN MCP Server.